**Companion plugins that users can remove separately**

A Claude Code plugin author may want other plugins to come along at install time while leaving users free to turn them off or remove them individually later. Version 2.1.331, released November 23, 2026, gave plugin manifests a way to declare exactly that kind of companion. The author names those plugins under `optionalDependencies` in the manifest.